Before her team adopts a new tool, Priyanka, a backend lead at a travel startup, wants to know exactly what Claude will be able to do to their stored vector data.

For the Pinecone plugin for Claude Code, the answer is a specific list. The plugin gives access to the Pinecone MCP server, which supplies the tools Claude uses to create, describe, upsert to and query indexes. Upserting means writing records into an index. The listing names seven tools:

```
list-indexes
describe-index
describe-index-stats
search-records
create-index-for-model
upsert-records
rerank-documents
```

Priyanka can map these onto the four actions. Creating an index goes through create-index-for-model, describing through describe-index and describe-index-stats, upserting through upsert-records, and querying through search-records. The remaining two tools are list-indexes and rerank-documents.